**How a Managed Agents budget works**

A budget on a Claude Managed Agents session sets the most that the session may spend, as a hard cap priced at public list rates. Its amount is expressed in cents, so "500" means $5. On reaching the cap, the session starts no new model requests and pauses with the stop reason `budget_reached`. It resumes when the budget is changed or removed. A deployment accepts the same budget and applies it to each session that it starts. Budgets were added on August 7, 2026.